**How to plan the harness for a repository maintenance agent**

Suppose you want an agent on the Claude API that updates dependencies in a repository on your build machine, runs the tests, and resumes the next day where it stopped. Three Anthropic-provided tools cover this: bash, text editor and memory. All three are client-side, so Anthropic supplies each name, schema and usage pattern, while your harness (the program that receives Claude's tool calls) performs the work. Plan one handler per tool.

1. **Shell commands.** Add the bash tool so Claude can run the test suite and the package manager. Claude only emits the commands; your handler executes them. Anthropic publishes a reference implementation, so start from that.
2. **File changes.** Add the text editor tool so Claude can read the dependency manifest and change it. Viewing, creating and editing files all go through your implementation. A reference implementation from Anthropic exists for this tool as well.
3. **Continuity between sessions.** Add the memory tool so that notes such as "two packages left to upgrade" outlast the conversation. Claude reads from and writes to a `/memories` directory. The storage backend behind that directory is yours to implement, so decide where the data will live before you ship.
4. **Check the loop.** Confirm that each of the three kinds of call reaches its handler. Declaring a client-side tool does not cause Anthropic to execute it, and a call without a handler does nothing on your machine.